A data engineer who runs overnight bulk jobs for a market research agency cares about one kind of limit only. His script downloads everything about the workspace and then throws away the entries that have nothing to do with batches.

List Workspace Rate Limits, a beta endpoint of the Claude API, can do that filtering on the server through its optional `group_type` query parameter. Each entry in the response belongs to a rate-limit group, and `group_type` keeps only the groups of one type. The accepted values are `batch`, `files`, `model_group`, `skills`, `token_count` and `web_search`. For his case:

```bash
curl "https://api.anthropic.com/v1/organizations/workspaces/$WORKSPACE_ID/rate_limits?group_type=batch" \
    -H 'anthropic-version: 2026-10-21' \
    -H "Authorization: Bearer $ANTHROPIC_API_KEY"
```

By default the endpoint lists only groups that have a workspace-level override, so if his workspace simply inherits the organization's batch limits he also needs `include_inherited=true` to see them.